The credentials for a music label's royalty lookup tool sit in a text file on one developer's laptop, and nobody has written down when any of them run out.

The tool uses a Claude Enterprise MCP tunnel to let Claude reach MCP servers in the label's network, and both gaps belong to the label. An organization running a tunnel must secure three things with its own secrets-management controls: the connect token, which authenticates the tunnel client's outbound connection, the setup token, and the TLS private keys. A connect token combined with either a setup token or a private key lets an attacker run a proxy that Anthropic trusts.

The organization must also replace three things in time: the connect token, the server certificate, and the certificate authority (CA). The developer should move the secrets into the label's managed store and track those three expiry dates.